# Worked example: letting Claude read a second project in Claude Code Projects

Claude Code Projects (public beta) gives each project one ongoing conversation, in which Claude starts a thread for each task. Suppose a developer on a Max plan has two projects, Mobile app and Payments API, and wants the mobile client to retry requests the way the backend does.

**The request.** In the Mobile app project conversation, she names the other project and says what she needs:

> Check my Payments API project for how it handles retries

Access is off for each project by default, so Claude asks for it.

**The choice.** She selects **Always allow**. That answer turns on the **Let Claude access this project from elsewhere** setting of Payments API. It isn't limited to Mobile app: Claude in all her other projects can now access Payments API until she turns the setting off.

**What she granted.** Claude in those projects can read the Payments API project conversation, threads, files, and instructions. In some cases it can also read the project memory, the notes Claude keeps about that project. The grant goes beyond reading, because Claude can also stop, rename, archive, or restore Payments API threads. While the setting is on, Claude Duet can access the project too.

**Undoing it.** Once the retry work is finished, she opens Payments API, the project being read, at claude.ai/code or in the desktop app. She goes to **Project settings > General** and turns off **Let Claude access this project from elsewhere**. The same control turns access on directly, without a request from Claude.

This kind of cross-project access is available on Pro, Max, and Ultra plans.